**Q: What do Gamma, Miro and Canva say happens when you send Claude Design work to them?**

Gamma said that anything you design in Claude can move straight into Gamma, fully editable, and that it built the connection with Anthropic. Miro said connecting with Claude Design means a concept can land early on its shared canvas, ready for the whole team to refine and build on together. Canva said it has seen users turn an initial prompt in Claude Design into real, usable work inside Canva's AI and design platform. All three companies appear on Anthropic's list of Claude Design connectors, which send work from Claude Design to other apps.